# Questions and Answers on Jurisdiction in `bar-prep-questions`

*Why does a bar drilling tool care where the student is sitting?*

The `bar-prep-questions` skill, found in the Law Student plugin of Anthropic's claude-for-legal repository and run as `/law-student:bar-prep-questions`, holds that the bar exam is a family of exams. An answer marked "correct" on one may be "wrong" on another.

*What two issues does it separate?*

One is exam structure, meaning what the jurisdiction administers. The other is rule content, meaning the places where the majority rule, the Uniform Bar Exam (UBE) default and the jurisdiction's rule can diverge.

*What does a structural difference look like?*

NextGen jurisdictions are one case. The skill describes them as rolling out starting July 2026 with an integrated foundational-concepts format. Four subjects lose their standalone status there: Trusts & Estates, Family Law, Conflict of Laws and Secured Transactions.

*And a difference in rule content?*

Civil procedure supplies one, where the Federal Rules of Civil Procedure (FRCP) and state rules can differ. The skill points to the California Code of Civil Procedure, citing 170.6 peremptory challenges, demurrers versus 12(b)(6) motions, and a different scope of discovery.

*Can a whole subject be called divergent or non-divergent?*

The skill uses Contracts to show that such a label misleads. California's statute of frauds carve-outs and its CA-specific consumer contract rules diverge. UCC § 2-207 and Restatement § 71 consideration do not. One tag stamped across the subject, whether it claimed divergence or denied it, would be wrong for some of those rules, so Claude is told to place each tag at the rule being tested.